`thread_not_found` is an HTTP 404 error code of the Claude Messages API (`POST /v1/messages`). A request continues a Thread by naming an earlier response in `previous_message_id`, and this code means that no usable Thread state was found for that value. The fix is to start a new Thread by replaying the full conversation with this field:

```
thread: {"type": "create"}
```